The Bubble MCP, currently in beta, is the connection that lets Claude work inside a user's account on Bubble, a visual app builder. According to Bubble's Claude marketplace listing, Claude can use it to create a new app in that account or connect to an app the user already has. Claude then builds the screens and logic the user describes and shares preview links, so the user can watch the app take shape.